A fresh installation of self-hosted Claude Managed Agents leaves five features switched off:

- MCP servers
- Git repositories
- Web tools
- Environment variable credentials
- The Files API

Each one stays off until a server setting enables it. Only the features that your application uses need setup, and that setup should be finished before you create the application's agents.